Pagination cursors on the cost and usage endpoints of the Claude Enterprise Analytics API are bound to the query that issued them. A cursor is the marker a client passes to continue through a multi-page result, and it works only while the query parameters stay the same. If you alter `products[]`, `group_by[]`, `order_by`, the date range, or any filter and still send the earlier cursor, the API answers with a 400 error. When you need different parameters, drop the cursor and begin again at the first page.